**Does archiving a shared Claude project remove its members?**

*We finished a piece of work, so I archived the Claude project. That wipes everyone's access, doesn't it?*

It doesn't. On Claude Team and Enterprise plans, archiving a shared project leaves its sharing permissions alone and removes nobody. The members, their permission levels, and the project knowledge are all preserved, and unarchiving brings everything back exactly as it was. If you want to revoke a person's access, remove them in the project's sharing settings. You can do that either before or after you archive the project.